**Q: Code review question. A teammate's Claude Managed Agents definition sets `multiagent.type` to `"multiagent_20261001"` and nothing else in that block. What can that agent actually do?**

It can start dynamic workflows and delegate to subagents, but it has no advisor. That type carries three settings, each enabled or disabled separately:

- `workflows` (default: enabled) lets the agent write programs that run many agents in the background.
- `subagents` (default: enabled) lets it delegate to agents you list and to agents it defines itself.
- `advisor` (default: disabled) gives it an advisor model to consult.

Changing one setting leaves the other two alone, so any combination is set per switch. Managed Agents is in beta (header `managed-agents-2026-04-01`). On Amazon Bedrock, the `multiagent` block accepts only the `coordinator` type, so `multiagent_20261001` and advisor models aren't available there.